**Keeping a self-hosted runner refusing deletes like `rm -rf` over SSH**

To have a self-hosted Claude Code runner go on refusing a delete like `ssh host "cd dir; rm -rf $DIR/*"`, give its active managed settings a deny rule for a single Bash command of any kind. `Bash(shutdown:*)` works as that rule. Sessions that receive server-managed settings need it there, and other runners need it in `managed-settings.json`. The step became necessary on January 5, 2027, when version 2.1.359 let more such deletes be decided, rather than refused, by auto mode.